`supplier-quote-request`, the claude-for-manufacturing skill that consumes the supplier-caused flag from `root-cause-capa`, blocks in four situations. If `approval_state` is not `approved`, it reports the flag as an unapproved finding and names who needs to own it. If `part_revision` is absent, the revision check cannot clear. If `supplier_id` is absent, there is no determination without a named supplier. If `evidence_against` is absent as a field, the producer did not follow its own ranking discipline.